An engineering lead named Aiko is planning an investigation. Her team's training portal embeds video meetings, and joining fails both for staff at one customer's office and on a developer's test setup. She wants a list of likely culprits before assigning the work.

The Zoom plugin for Claude, a partner-built plugin in Anthropic's knowledge-work-plugins repository, names three common root causes of join timeout and browser restriction errors in its Meeting SDK web reference:

1. Network blocks, where organization policy blocks WebSocket, media or Zoom domains.
2. CSP (Content Security Policy) or proxy rewriting that breaks SDK resources.
3. Mixed content or non-HTTPS in development environments.

The list gives Aiko a way to divide the work. For the customer's office, one engineer can look at organization policy blocks and proxy rewriting. On the test setup, another can check for mixed content and pages served without HTTPS.